**Highlighting the cited sentence in my UI**

*Which fields in a Claude API response tell me where a cited passage sits in a plain text document?*

Look in the `citations` list on the response's text blocks. For plain text documents, entries have the type `char_location`. Given the document "The grass is green. The sky is blue.", a block citing the second sentence looks like this:

```json
{
  "type": "text",
  "text": "blue",
  "citations": [
    {
      "type": "char_location",
      "cited_text": "The sky is blue.",
      "document_index": 0,
      "document_title": "My Document",
      "start_char_index": 20,
      "end_char_index": 36
    }
  ]
}
```

`document_index` and `document_title` identify the document, and `cited_text` holds the quote. Highlight from `start_char_index` up to, but excluding, `end_char_index`. The first sentence, "The grass is green. " with its trailing space, spans 0 to 20.